A user profile ID identifies a platform's customer on requests to Claude Platform, and the platform keeps sending it after that customer leaves Enterprise Frontier Safeguards (EFS). What changes is the workspace that handles the requests. The workspace without EFS applies storage, retention and Anthropic Human Review settings of its own. If the customer has their own bucket or key, that workspace doesn't use either one, so the platform asks a customer who holds a bucket before moving their traffic.